`forceLoginMethod` set to `"gateway"`, or `forceLoginGatewayUrl` set without `forceLoginMethod`, makes Claude Code skip the first-run check of `api.anthropic.com` and `platform.claude.com` when the value comes from a managed settings file, MDM policy, or policy helper. Sign-in then opens on the **Cloud gateway** screen instead of an Anthropic sign-in method. The check is also skipped when a managed settings source exists on the machine but can't be read, because it may contain the gateway configuration. Before v2.1.247, Claude Code still ran the check under this configuration and exited with `Unable to connect to Anthropic services` if Anthropic's endpoints were unreachable.